A systems administrator at a university wants to know what happens when the provider's check on a shell command returns no answer. Her staff use Claude Desktop 19.39161.1 or later with Claude Platform on AWS, where Claude-tab sessions in **Manual** mode ask the inference provider to review Claude's shell commands.

When a command gets no verdict, the organization's `builtinToolPolicy` setting decides the outcome. The default is that the command runs. There is an exception: Claude can refuse the command if the content of the request prevented the review, for example because the request was too long. If she wants a person involved in these no-verdict cases, she sets `Bash` to `"ask"` in `builtinToolPolicy`, and Claude then asks the user before running the command. Flagged commands are different: they don't run, and Claude doesn't ask.